**Putting a workspace on a federation rule, or taking it off**

Taking a workspace off a federation rule in the Claude API needs both IDs and the `DELETE` method; the operation is Remove Federation Rule Workspace:

```
DELETE /v1/organizations/federation_rules/{federation_rule_id}/workspaces/{workspace_id}
```

Putting one on uses `POST /v1/organizations/federation_rules/{federation_rule_id}/workspaces` (Add Federation Rule Workspace), and a `GET` on that path shows the rule's workspaces (List Federation Rule Workspaces). An Admin API key is not accepted for any of the three. Callers use an `org:admin`-scoped OAuth access token from `ant auth login --scope org:admin` or a workload identity federation rule.